# Design note: what goes into a `/big-bets` run and where it executes

`/big-bets` is a Claude Code command, in public beta on some plans, that ranks large jobs by the money they could make or save. It is unavailable in organizations with the HIPAA configuration. This note traces the inputs to a run.

**The repository.** Running the command opens a dialog, which says if the run uploads your repository. A cloud session, meaning a Claude Code session on cloud infrastructure, starts in auto mode after you confirm. Most runs are done within an hour. While the **Allow self-hosted environments** setting is on for an organization, a run that needs an upload stops with `Your organization doesn’t allow this upload`. Pushing the repository to github.com and installing the Claude GitHub App on it avoids the upload.

**Bills and usage data.** These are an addition that you make after the session has started. Open the session and attach them, and Claude has more to work with when looking for jobs.

**Connectors.** Claude can use the connectors you have set up. The way to direct it to a particular one is to mention it by name in a message in the session.

**The execution environment.** A cloud session runs by default in an isolated, Anthropic-managed VM. In Anthropic-hosted environments, that VM's network access is limited by default, and it can be disabled. One path stays open even then: Claude Code can still communicate with the Anthropic API, which may let data exit the VM. A disabled network setting therefore does not mean that everything in the session stays inside the VM.